# Briefing: What the SDK Does and What the App Answers in Zoom Custom UI

**Subject.** Custom UI mode in the Zoom Meeting SDK for Windows, according to the partner-built Zoom plugin in the anthropics/knowledge-work-plugins repository. The SDK renders video into the app's window, and the app controls layout and reacts to notifications.

**The SDK's libraries.** The plugin lists eight relevant DLLs by role:

| Role | Files |
|---|---|
| Core video rendering | `zVideoUI.dll`, `zVideoApp.dll`, `zVideoAppFrame.dll` |
| FFmpeg decoders | `avcodec_zm-59.dll`, `avutil_zm-57.dll`, `swscale_zm-6.dll` |
| Intel DNN for AI features, such as background blur | `clDNN64.dll`, `mkldnn.dll` |

**When a layout notification arrives.** The video container, the surface on which video is rendered, receives `onLayoutNotification(RECT wnd_client_rect)`. The app should then recalculate the position of each video element and set it again with `SetPos`, using RECTs relative to the container's client area and not screen coordinates.

**When someone starts sharing.** `onSharingSourceNotification` signals the start of a screen share. The app responds on the share render, the SDK child window that displays shared screens, by calling `SetShareSourceID(shareSourceID)`, then `Show()`, then `SetViewMode()`. The view mode is `CSM_FULLFILL` or `CSM_LETTER_BOX`.

**When the SDK destroys an object.** Containers can be destroyed by the SDK without a call from the app, with the end of a meeting as one example. Two callbacks on the `ICustomizedUIMgrEvent` interface exist for this case: `onVideoContainerDestroyed` for the video container and `onShareRenderDestroyed` for the share render. They give the app the chance to null out the pointers it holds.